A non-lawyer who has not confirmed attorney review can still get research, format extraction and a marked-DRAFT to show an attorney. What that user cannot get is the final version of a board or committee written consent that is ready for signatories. Only an explicit yes to the attorney-review question unlocks it. The instruction reads: "Do not produce the final signatory-ready draft past this gate without an explicit yes." It belongs to Step 4.5 of `/written-consent`, a skill in the corporate-legal plugin of Anthropic's claude-for-legal repository.